Tracy AI Interviewer is an AI interviewer made by Qode and listed as a plugin in the Claude marketplace at claude.com/marketplace/plugins/tracy-at-qode. It sets up one-to-one interviews by AI video and audio. Each interview runs as a natural two-way conversation between Tracy and a single participant. Through the plugin, a user can get suggested questions, invite participants after a preview and read each participant's result.